**I assume the Zoom UI Toolkit still lets me get at the lower-level SDK when its options run out. True?**

True. For cases where the Zoom Video SDK UI Toolkit offers too little customization, the Zoom plugin's pre-built video UI guide shows how to access the SDK underneath it. Calling `uitoolkit.getClient()` returns the raw Video SDK client. You can also subscribe to the raw SDK's events, of which the guide says there are 80+, and it uses `user-added` as its example:

```javascript
const client = uitoolkit.getClient(); // Get raw Video SDK client
uitoolkit.on('user-added', (payload) => {
  // Listen to 80+ raw SDK events
});
```

The guide's other option is migrating fully to the raw Video SDK.